An error in reply to the `server/discover` probe does not always indicate a legacy server. In the Model Context Protocol (MCP) stdio transport, specification 2026-07-28, a modern (per-request-metadata) server may simply lack the version that the client asked for. Falling back to the `initialize` handshake is wrong in that case, and the client instead picks a version from the `supported` list that the server advertises. The signal for this case is a recognized modern JSON-RPC error such as `UnsupportedProtocolVersionError`.